Two dashboards with the same numbers are, by the reasoning given in Anthropic's Claude for Manufacturing plugin, how a meeting ends up disputing which to believe. The plugin therefore allows a single publisher for the Operations dashboard. A standalone run of `daily-production-report` presents its page in the conversation, as does the skill chain called Chain 4. Publishing is left to the overnight chain, `morning-plant-pulse`.